**Token cost: Skills versus writing the instructions in my prompt?**

*Numbers, please.*

The Claude Cookbook Skills tutorial of October 14, 2025 gives this comparison for Skills, a beta feature of the Claude API:

| Approach | Token cost | Performance |
|---|---|---|
| Manual instructions in the prompt | 5,000-10,000 tokens per request | Variable quality |
| Skill metadata only | Minimal (name and description) | Expert-level |
| Skill fully loaded | About 5,000 tokens when used | Expert-level |

The difference comes from when you pay. Hand-written instructions cost 5,000 to 10,000 tokens on every request. A Skill starts out as metadata alone, meaning its name and description, and the roughly 5,000-token full load happens only when Claude uses that skill.